A chat bot at an e-commerce company posts each new connector request from Claude Enterprise members into an admin channel. It reads them with a Compliance Access Key that has `read:compliance_org_data`. Admins now want Approve, Deny and Block buttons under each message.

The compliance key can't power those buttons. It can call the read endpoints of the Admin API's Connectors API while the Compliance API is on, but it can't approve or deny a request. It also can't set or remove a block, the setting that bars a connector from requests. Those four writes need an Enterprise Admin API key that has the write scope for connector requests.

The developer can leave the polling on the compliance key and route button clicks through the Enterprise Admin API key. The Connectors API is in beta, needs `anthropic-beta: ce-connectors-2026-09-16` on every request, and is unavailable with HIPAA readiness enabled.